**I'm new to this. Our team's plugins include hooks written as Bash commands. Will those just work in Claude Desktop on 3P on our Windows machines?**

Only if Git for Windows is on the device. In Claude Desktop on third-party (3P), a hook command that was written for Bash depends on Git for Windows being present on the Windows device. Hooks can arrive from two places worth reviewing: plugins, as in your case, and Claude Code managed settings. Before the rollout, find out whether your Windows devices have hooks from either place, and whether the devices with Bash hook commands have Git for Windows installed.